**No verdict from the classifier in Claude Code auto mode**

"No verdict from the classifier" is one of the fallback cases of Claude Code auto mode, where a classifier model reviews Claude's actions instead of you. It arises in two situations: a safety check separate from auto mode refuses the classifier's own request, or the classifier's response doesn't parse. In both, Claude Code blocks the action. Unlike an ordinary classifier block, the action isn't listed under the **Recently blocked** tab in `/permissions`.